**The "1 hour" limit on Claude Platform OAuth client assertions: counted from when I send the request?**

It's counted from `iat`, the time your identity provider issued the JWT. In Claude Platform OAuth (beta), a client assertion's expiry claim, `exp`, can be no more than your issuer's maximum lifetime after `iat`. One hour is the default for that maximum.

Under the default, an assertion with `"iat": 1791230000` may have an `exp` up to `1791233600`, which is 3,600 seconds later. A JWT issued with a two-hour span between `iat` and `exp` exceeds the default cap even if you hold it until only ten minutes remain, because the rule compares the two claims. If your issuer's maximum lifetime isn't the default, that value is the cap.